**`status`, `name`, and `error` on `system/plugin_install`**

`status` on a Claude Code `system/plugin_install` event, emitted in a `claude -p` stream when `CLAUDE_CODE_SYNC_PLUGIN_INSTALL` is set, takes one of four values. `started` and `completed` bracket the overall install. `installed` and `failed` report on individual marketplaces. Two optional string fields add detail: `name` holds the marketplace name and is present on `installed` and `failed`, while `error` holds the failure message and is present on `failed`.